The 3-statement-model skill in Anthropic's anthropics/financial-services repository gives font color and fill color separate jobs in a financial model. Font color signals what a cell is: an input, a formula or a link. Fill color signals where you are: a header, data or a check. In the default palette, for example, inputs have blue `#0000FF` font, while check rows have medium blue `#BDD7EE` fill.